"The founder's playbook: Building an AI-native startup," an Anthropic guide, lists three ways founders can use AI as an on-call expert. Deep research covers competitive analysis, market sizing and financial modeling. Document drafting covers pitch decks, case studies, investor memos, PRDs and contracts. The third use is as a strategic thinking partner, which the playbook illustrates with devil's advocate analysis, pre-mortems, scenario planning and roadmap optimization.